**Making Claude API activity part of an existing trace**

Seeing Claude API work underneath your application's own operations in OpenTelemetry depends on where the call is made. Place the Anthropic Ruby SDK call inside a span (a traced unit of work) that your code has started. The resulting hierarchy has three levels: the application's span is the parent of the SDK span, and the SDK span is the parent of the API span.